Fatima maintains a dashboard for an online workshop business. Live messages from a Zoom meeting reach her code, but she is unsure which field holds the spoken words, which holds the typed chat, and which holds a newcomer's name.

In the Zoom plugin's guide "Retrieve Meeting Details and Subscribe to Events", the sample handler for RTMS (the real-time media and events WebSocket) reads a different field for each message type, where `message` is the parsed JSON:

| `message.type` | What the sample reads |
|---|---|
| `transcript` | `message.data.text` |
| `chat` | `message.data.message` |
| `participant_joined` | `message.data.user_name` |
| `participant_left` | `message.data.user_name` |
| `audio` | `message.data` |

Audio is the exception: the whole `message.data` value is handed on for processing rather than logged.

```javascript
case 'audio':
  processAudioChunk(message.data);
  break;
```

In the sample, `processAudioChunk` is an empty placeholder for transcription or analysis of raw audio.